The lead-finder skill in Anthropic's Small Business plugin includes a table showing where the list of companies lives for each industry when Claude does web research. For healthcare it names state provider directories, practice association lists, and facility licensing records. For restaurants and retail it names health inspection databases, delivery platform listings, and mall and district directories. For professional services it names bar and CPA association directories and industry award lists.